**REVIEW.md (anthropic-sdk-csharp): duplicated validation and altered requests**

`REVIEW.md`, the review instructions for the Anthropic SDK for C# in anthropics/anthropic-sdk-csharp, names two kinds of request handling as Important findings. One is a client-side copy of validation that the API does. The other is code that validates, reorders, defaults or drops part of a request the caller built. Reviewers report both under the same heading as functional bugs.